**I assumed the Anthropic Terraform provider was a stable release, so my configuration won't need touching once it works. Is that right?**

No. The Anthropic Terraform provider is in public beta, and its README describes it as beta pre-release software. Anthropic warns that, as development continues, there may be breaking changes that require updates to your configuration.

The README also states the terms that apply. The provider is supplied under your agreement with Anthropic, such as the Commercial Terms of Service, and under the Beta Services section of the Service Specific Terms. Anthropic asks for suggestions, bug reports, feature requests and general thoughts as issues filed in the GitHub repository anthropics/terraform-provider-anthropic.